**When the ordinary connector steps still work for an internal sign-in server**

Only one situation lets an Owner use claude.ai's standard custom connector steps for a Claude Enterprise MCP tunnel when the OAuth authorization server is internal or rejects Anthropic through its source-IP allowlist: that server has a tunnel route and split metadata. Without a route, set up OAuth sign-in in their place; with a route but without split metadata, set the Tunnel OAuth configuration. Even in the working situation, sign-in can fail if the route's hostname is missing from the MCP server's `/.well-known/oauth-protected-resource`. Add it there first, in the `authorization_servers` field.